Claude Code has terminal install commands for several setups, and a user pastes the one that matches the machine.

On macOS, Linux or WSL:

```
curl -fsSL https://claude.ai/install.sh | bash
```

In Windows PowerShell:

```
irm https://claude.ai/install.ps1 | iex
```

With Homebrew:

```
brew install --cask claude-code
```

Afterward, this command verifies that the installation worked:

```
claude --version
```

These commands are for terminal use. Claude Desktop already includes Claude Code, so its users have nothing further to install.